**Content in a Claude response that isn't the answer**

Code that reads `content[0]` and expects a `text` field breaks when a Claude API response includes reasoning, because the reasoning comes first. The fix is to select blocks by `type` and take the answer from `text` blocks. The reasoning content still needs care: its summary may be displayed, its signature must be stored whole, including when streamed, and it has to be returned unedited in the assistant message it came from. It cannot be written by hand. Two block types make up this content, thinking blocks (`thinking`) and redacted thinking blocks (`redacted_thinking`).